**Why do some of my EFS requests carry `anthropic-beta` and others don't?**

*I turned on request logging while scripting customer-owned storage on Google Cloud Storage. Bucket calls show `anthropic-beta: efs-2026-10-01`, which I never set. My workspace call shows no such header. Bug?*

That split is expected. Enterprise Frontier Safeguards (EFS) is in beta, and the `ant` CLI and the Anthropic SDKs add `anthropic-beta: efs-2026-10-01` for you on External Storage requests. An External Storage is Anthropic's record of your bucket, as opposed to the bucket itself.

Workspace requests that set `inference_data_privacy` are treated differently: neither the CLI nor the SDKs put the header on them. Supplying `efs-2026-10-01` there is your job. In `ant`, use the `--beta` flag. In an SDK, pass the value to the SDK yourself.